# Reference card: three version thresholds for Anthropic SDK tracing

OpenTelemetry tracing in the Anthropic SDK depends on third-party packages, and three version numbers decide whether certain parts work.

| Language | Package | Threshold |
| --- | --- | --- |
| Java | `opentelemetry-api` | 1.57.0 |
| TypeScript | `@opentelemetry/exporter-trace-otlp-http` | 0.300.0 |
| Python | `mcp` | 2.0 |

**1.57.0 is a minimum.** The Java SDK needs `opentelemetry-api` 1.57.0 or later. If some other dependency sets it lower, the tracer provider that you registered to create and export spans doesn't receive the SDK's spans, or the Claude API doesn't receive trace context. Upgrade the package to resolve it.

**0.300.0 is a compatibility boundary.** Exporter releases from this version need a newer `@opentelemetry/api` than `@opentelemetry/sdk-trace-node` permits, and the import fails with "Named export 'SeverityNumber' not found". To stay on `@opentelemetry/sdk-trace-node`, run `npm install @opentelemetry/exporter-trace-otlp-http@"<0.300"`. To use the latest exporter, replace `@opentelemetry/sdk-trace-node` with `@opentelemetry/api`, `@opentelemetry/sdk-trace`, `@opentelemetry/context-async-hooks`, and `@opentelemetry/core`, then register the tracer provider as the Anthropic SDK's tracing setup does.

**2.0 is where a capability starts.** During an MCP tool call, the Anthropic SDK's tool span is the current span. From version 2.0, Python's `mcp` package passes the trace context to the MCP server in `_meta`. The version alone isn't enough, because the server must read `_meta` before it can add its spans under the tool span. The C# `ModelContextProtocol` package sends the context too. The MCP SDKs for TypeScript, Go, Java, Ruby, and PHP don't send it on their own.